**Status flipped from `matches_profile` to `failed_check_accepted_risk` on the Compliance API's Security posture endpoint. We have a placeholder on that control. Meaning?**

The accepted risk is in effect. Your placeholder came from row 9 of the daily check's decision table: the newest activity in your SIEM was `attested`, `changed`, or `renewed` with `accepted_risk`, while the response had `attestation` `null` and a `status` of `passed`, `matches_profile`, or `exceeds_baseline`. That stand-in record resolves when the attestation shows in the response. Because it shows as `failed_check_accepted_risk`, flag the resolution for review, and do so once.